# Giving a gateway alias the right effort levels and limits in Claude Desktop

A gateway alias is one kind of Model ID that Claude Desktop cannot identify. Release v4.29.0 (2026-10-27) let administrators state which Claude model sits behind such an ID, so that it takes on that model's effort levels and limits. A single entry with this setting is enough to stop every session started by Claude Desktop from reading the person's own `modelPicker` value in Claude Code's settings. The mapping goes in the `behavesAs` field of an `inferenceModels` entry in the managed configuration.